**Q: Managed Agents `agent_with_overrides`: which fields go in it?**

Besides its `type`, the object identifies the base agent and carries the values to change for one Claude Managed Agents (beta) session. Pass the agent's `id`. Add `version` if you want a particular agent version as the base; without it, the latest version is used.

Five fields can be overridden, in any combination: `model`, `system`, `tools`, `mcp_servers`, and `skills`. In the Ruby SDK, the system prompt field is spelled `system_`. This Python SDK call builds on version 1 and replaces the system prompt:

```python
session = client.beta.sessions.create(
    agent={
        "type": "agent_with_overrides",
        "id": agent.id,
        "version": 1,
        "system": "Answer in short bullet points.",
    },
    environment_id=environment.id,
)
```